**How far `Resource belongs to another organization` protects you**

The message `Resource belongs to another organization` is one way the Anthropic Terraform provider can respond after you move a configuration to a different organization. It halts the run, but it can't be counted on to appear for every switch. A plan may instead propose creating a resource a second time. Applying such a plan has a side effect: the original resource is left outside Terraform. After changing `organization_id` in the provider block, read the plan for repeated creations before you apply.